**A test that expects a 400 for a made-up model name**

An integration test sends a deliberately invalid model name and asserts that the call fails with status 400. It passes against the legacy Claude Enterprise usage and cost reports, which reject a model name they don't recognize. Pointed at the beta Usage and Cost Analytics API, it fails, because no error is returned there and the unknown name matches nothing. The assertion should change to expect no matching rows from the unrecognized value in `models[]`.